**Q: Halfway through a chat I want to give Claude a new system-level instruction. Which beta flag unlocks that?**

A: None is needed. The Claude Messages API allows messages with `role: "system"` in the middle of a conversation, placed inside the `messages` array, and no beta header is required. In the Anthropic Python SDK, that means the regular `client.messages.create(...)` call, with no `betas` list for this feature.

The condition is the model. Mid-conversation system messages are allowed only on models that support them, so confirm support for the model you send requests to before you depend on it, and check again if you switch models.

Position matters as well. The first entry in `messages` must still have the role `user`, so a system message can't open the array. Instructions for the start of the chat go in the `system` parameter.